**How do I get the user's name from Sign in with Claude?**

*I'm requesting `openid email`. What does that cover, what will users see, and how do I get a name to greet them with?*

Scopes say what your app is asking for. In the Sign in with Claude beta, `openid email` requests the user's identity and their email address, and the approval page lists these as **Confirm your identity** and **Share your email address**. The name needs one more scope, `profile`. In the Python dictionary of query parameters for the authorization URL, the entry becomes:

```python
"scope": "openid email profile",
```

With these scopes, the approval page doesn't ask the user for an organization.